**Letting users sign in to a custom connector in the Claude Office add-ins**

To sign users in to your own MCP server in Claude for M365 on a third-party platform, the server must name an authorization server that meets the add-in's OAuth sign-in requirements, including a `registration_endpoint` that accepts dynamic client registration. An identity provider lacking that feature has to sit behind an authorization server you run, which forwards users to the provider by redirect. This arrangement is the one to use for Microsoft Entra ID, which doesn't offer dynamic client registration and so can't be named directly.